**Go-live checklist for Idira SWA workloads on the Claude API**

Workload Identity Federation exchanges a JWT-SVID, the short-lived token from Idira Secure Workload Access (SWA), for an Anthropic access token. A federation issuer tells Anthropic about the trust domain that signs the tokens, and a federation rule selects the workloads that get access. Confirm each item before release.

- [ ] **Issuer count equals trust domain count.** Issuer URLs and signing keys differ from one trust domain to the next, so three trust domains need three federation issuers.
- [ ] **Key delivery fits the network.** An issuer in `discovery` mode has to be public. Where Anthropic can't reach it, supply the public keys through a different JWKS source mode.
- [ ] **Wildcards stand only for changing names.** For a SPIFFE ID whose last part is a pod or container name, `*` replaces that part of `subject_prefix`, for example `spiffe://prod.example.com/k8s-nodegroup/ns/my-namespace/sa/my-service-account/*`.
- [ ] **A `/` precedes that `*`.** All workloads whose IDs start with the prefix gain access, and dropping the slash would let in `my-service-account-2`.
- [ ] **A test call leaves a record.** Claude's reply is half of the evidence. The other half is a successful exchange on the **Authentication events** tab in the Claude Console.
- [ ] **No competing credential is in use.** A reply without a recorded exchange shows that the SDK picked another credential. Clear these variables and test again:

```bash
unset ANTHROPIC_API_KEY ANTHROPIC_AUTH_TOKEN
```